**List project attachments and List project collaborators (Compliance API)**

List project attachments and List project collaborators are two endpoints in Anthropic's Compliance API that operate on the project named by `project_id`:

```
GET /v1/compliance/apps/projects/{project_id}/attachments
GET /v1/compliance/apps/projects/{project_id}/collaborators
```

The attachments endpoint lists the files and documents attached to the project. The collaborators endpoint lists three kinds of entry on the project: users, groups, and organization-wide grants.